**Worked Example: A Support Lead Reviews Richpanel's AI from Claude**

A support lead whose team uses the Richpanel helpdesk has added the Richpanel AI connector to Claude. She wants to understand and improve the AI support agent, and she works through four of the connector's capabilities.

1. **She asks for a report.** In one request she gets volume, first response, resolution time and CSAT (customer satisfaction score). She also asks how the AI compares with her human team, which the connector supports.

2. **She asks what to fix next.** The connector returns a ranked list of what is holding back her team's autonomous resolution rate, meaning the share of conversations the AI resolves on its own. Sample conversations come with the list.

3. **She examines one conversation.** The connector shows why the AI did what it did: every tool it called on that conversation, what was approved or gated, and why it stopped.

4. **She changes the AI safely.** She edits the AI's instructions in a private draft and tests them.

The connector offers eleven lookup and analytics tools for reading Richpanel data:

- Analytics: `get_available_metrics`, `query_analytics`
- Conversations: `get_conversation`, `list_conversations`, `search_conversations_by_customer`, `list_ai_closure_candidates`
- People and teams: `get_customer_by_email_or_phone`, `get_user`, `list_users`, `list_teams`
- Tags: `list_tags`